# Case study: the evidence behind MCP's move to JSON Schema 2020-12

Proposal SEP-2106 (created 2026-01-06, Final) loosened the tool schemas of the Model Context Protocol (MCP). To show that the earlier limits had real costs, it pointed to one SDK inside the MCP ecosystem and one standard outside it.

**Inside the ecosystem.** FastMCP, among the most popular Python SDKs for MCP, had built extensive workarounds for object-only outputs. Non-object returns were wrapped by a dataclass named `_WrappedResult`. A custom extension, `x-fastmcp-wrap-result`, let clients unwrap them again, which meant that SDK and client each needed matching logic. FastMCP also raised a `ValueError` reading "Output schemas must represent object types due to MCP spec limitations." Two real bugs followed from these workarounds. Under issue #2455, all tools on a server broke because of `$ref` schemas without `type: object`. Under issue #2421, users were confused by unexpected `{"result": ...}` wrapping.

**Outside the ecosystem.** OpenAPI had been through a similar evolution. OpenAPI 3.0 used an "extended subset" of JSON Schema and imposed its own restrictions, such as demanding `nullable: true` instead of permitting `"null"` as a type. OpenAPI 3.1 aligned fully with JSON Schema 2020-12 and accepted breaking changes to do so. Tooling compatibility improved and ecosystem confusion fell.

The proposal set the two histories side by side, with `inputSchema` meaning a tool's argument schema and `structuredContent` the structured part of its result:

| OpenAPI's problem | MCP's parallel |
| - | - |
| `type` must be string, not array | `inputSchema` only allows specific fields |
| Couldn't use standard null handling | Can't use `oneOf`/`anyOf` in schemas |
| Custom `nullable` keyword | Object-only `structuredContent` |
| Caused tooling confusion | Causes SDK workarounds |

SEP-2106 argued that MCP could learn from OpenAPI's experience instead of repeating the same evolution over several years.